Removing the developer tools and the install-unpacked-extension option from Claude Desktop on 3P does not shut out every extension. Previously installed unpacked extensions continue to function, a folder copied by hand into the app's extensions folder gets through, and packaged `.mcpb` extensions answer to the separate key `isDesktopExtensionEnabled`. The switch that takes away those developer options is the boolean key `developerModeEnabled` ("Allow Developer Mode", since 2.37337.1), turned off.